Claude for Manufacturing, Anthropic's plugin for plant work, does not schedule itself. Its `morning-plant-pulse` skill supplies a run that is safe to execute unattended, while the trigger that starts the run comes from the host. The skill instructs Claude never to tell a user that the report has been scheduled. Calling the run overnight is accurate; saying that it was scheduled is not.